Reading files, exploring code or making changes can all happen away from the main conversation in Claude Code. The work goes to a separate, self-contained Claude instance that operates independently in a context window of its own, and the main conversation receives just the relevant results after the task finishes. Anthropic's name for this isolated instance is a subagent.